Merging branches and rebasing are git operations that Claude is instructed to avoid when working on GitHub issues and pull requests, along with any other git operation that goes beyond pushing commits. The instruction comes from Claude Code Action, Anthropic's GitHub action for Claude Code, whose documentation counts these branch operations among Claude's limitations.